A subagent in Claude Code suits tasks where only the answer is needed. Take the question "where are the authentication endpoints located?" The subagent does the work in its own separate context window, the space that holds an agent's working memory, and returns just a summary to the main agent. The primary context stays clean because it receives the result and not the steps taken to reach it.